Kwame leads a working group in the Model Context Protocol (MCP) community. His group has strong views about what the next specification should address, and he wants to raise them while the direction is still being shaped, not after the priorities are set.

The first two milestones of the MCP release cycle tell him when to act. Planning begins 8 months before release. At that point the Core Maintainers propose a roadmap and gather feedback from maintainers and working groups, so this is the stage for his group's input.

Core Maintainer review opens 6 months before release. Priorities are published then, and scheduled reviews of SEPs, the proposals for changing the specification, begin. Kwame gathers his group's feedback for the planning stage and expects scheduled proposal reviews to start two months after planning begins.